**Q: Why did my chat with the head of research start over after I staffed the desk?**

The restart is deliberate. In Claude Managed Agents, resources attach when a session is created. In the research-desk workshop from Anthropic's cwc-workshops repository, your first conversation with the head-of-research agent began in Act 1, before any memory store existed. Clicking "Staff the desk" in Act 2 creates the memory store `desk-memory`, which holds the desk's long-term knowledge. The workshop restarts the head's conversation at that point so that the next session can mount the new store when it is created.